**`helm upgrade` finished after my settings change to self-hosted Claude Managed Agents. What next? And if new pods fail but old ones still serve, can it wait?**

Next, restart the server deployment and watch the result:

```bash
kubectl -n cma-server rollout restart deployment -l anthropic.com/role=server
kubectl -n cma-server rollout status deployment -l anthropic.com/role=server --timeout=5m
```

The first command restarts the servers in the `cma-server` namespace, selected by the label `anthropic.com/role=server`. The second reports on the rollout, with a five-minute timeout.

Don't let a failure sit. When the new servers can't start, the old ones do hold on to the previous settings, but only until they themselves restart. That protection is temporary, so fix the problem right away.